Priya builds a booking app and noticed that every morning the coding assistant in her terminal seemed to have forgotten yesterday's conversation. She kept a text file of reminders and pasted it in at the start of each session.

The forgetting is expected in Claude Code, because each session begins with a fresh context window. Two mechanisms carry knowledge from one session to the next. CLAUDE.md files contain instructions that Priya writes herself to give Claude persistent context. Auto memory consists of notes that Claude writes on its own, based on her corrections and preferences.

Priya can move her pasted reminders into a CLAUDE.md file, which Claude reads at the start of every session. With auto memory turned on, Claude also records what it learns when she corrects it, so those lessons need no manual upkeep.